A `deniedModels` entry in Claude Desktop on third-party (3P), version 20.10192.0 or later, also reaches aliases. The `behavesAs` field on an `inferenceModels` entry names the Claude model behind an ID the app can't identify, such as a gateway routing alias. When `deniedModels` turns off a Claude model, each ID whose `behavesAs` names that model is turned off too. Here, `acme-claude-sonnet` is off:

```json
{
  "inferenceModels": [
    {
      "name": "acme-claude-sonnet",
      "behavesAs": "claude-sonnet-5"
    }
  ],
  "deniedModels": ["sonnet"]
}
```